So that a read-only audit key can never remove content, the Claude Compliance API splits reading and deleting into separate scopes. A Compliance Access Key holding just `read:compliance_user_data` can fetch a chat, but a `DELETE` request for that chat, or for a file, project or code artifact, comes back as 403 `permission_error` with `Needed: ['delete:compliance_user_data']` in the message. Create another Compliance Access Key and select `delete:compliance_user_data` for it; the existing key cannot be upgraded.